**Q: Our drain loop for Claude Managed Agents (beta) logs cancelled jobs as successful. It treats `end_turn` as "finished normally". Isn't that what it means?**

Not exclusively. A turn stopped by `user.interrupt` ends with `stop_reason: end_turn`, exactly like a turn that completes on its own. No interruption-specific stop reason exists, so a loop that reads the stream until the session goes idle can't separate the two cases from `stop_reason` alone. Track the interrupt yourself, as in this TypeScript:

```ts
let interrupted = false;
await client.beta.sessions.events.send(sessionId, {
  events: [{ type: 'user.interrupt' }],
});
interrupted = true;
```

Check that flag when `end_turn` arrives and label the job accordingly.